**Connection check passed, but a Claude Tag channel still gets 403**

A green result on the connection check doesn't prove that real channel agents are admitted. In Claude Tag's federated agent access, a gateway that allows only named agents returns 403 to any channel whose agent is missing from its rule. The check can succeed anyway, since it uses a reserved agent that the rule does list. Gateways pinning exact subjects should include that reserved agent while granting it no access. The console calls it the **Control subject**.